**An exception that carries tokens?**

*Noticed `new_tokens` on `RefreshOnHoldError`. Usually it's None. What am I meant to do when it isn't?*

Store those tokens, and don't refresh again. In the Python refresh sample for Linked billing (Claude Platform OAuth, beta), a set `new_tokens` means `auth.claude.com` issued a new pair and only the write to your secret store failed. The sample gets there after five `save_tokens()` attempts, with waits of 1, 2, 4 and 8 seconds between them:

```python
for attempt in range(5):
    try:
        save_tokens(connection_id, tokens)
        return tokens.access_token, tokens.expires_at
    except OSError:  # your secret store's error type
        if attempt < 4:
            time.sleep(2**attempt)
```

The old refresh token has been replaced by then, and resending it can end the customer's link. Swap `OSError` for the error type that your own secret store raises.